**Q: We got one email with several drawings attached, each a different part. My belief is that the claude-for-manufacturing intake form treats that as a single inquiry. Correct?**

Correct. The intake form has one line-item row per part, and its contract states: "A multi-attachment RFQ is one inquiry with several line items, never several inquiries." An RFQ is the customer's request for quote. Each part in your email therefore becomes its own row with its own `line_no`. The `required_delivery` date is set per line because lines can differ, and it may be null. If one of the parts is a repeat part, the optional `eau` field, a number or null, holds its estimated annual usage.